Omar runs the identity provider, the system that handles staff logins, for a municipal court. Clerks are being refused when they try to sign in to Claude, and the court's Claude for Government tenant administrator asks him to look at the problem with her.

They open **Settings > Readiness** in the tenant admin portal, where the check **Fix the identity provider's email attribute** is unfinished. It means that sign-in attempts were refused because the identity provider didn't send an email address.

This check is the tenant administrator's to clear, and there are two places to make the fix: the identity provider's sign-in configuration, or **Attribute mapping** in the tenant admin portal. With Omar beside her, she starts in the identity provider's sign-in configuration to see why no email address is being sent.